# Rehearsing a workspace move before real customers are involved

Linked billing, in beta on the Claude API, lets customers pay for your product's Claude usage through their own Claude organization. Requests made with a customer's own access token run in your OAuth app's default workspace, and moving that setting is worth practicing.

**Pick where to practice.** A newly created app begins in testing, so before launch your production app and its test users are enough to try linking. Registering a separate test app is optional. It comes with its own connections, test users, status and operator service account. Because a connection works only with the app that the customer linked, keep real customers on a single production app for as long as you offer Linked billing.

**Run the move in order**, ideally with one test user who has a refresh token and one who doesn't:

1. Confirm that the operator service account belongs to the new workspace.
2. On the **Client authentication** tab, click **Change workspace**, select the workspace and click **Save**.
3. Let a few minutes pass. Refreshing sooner can hand you tokens that still run in the earlier workspace.
4. Refresh the OAuth tokens of everyone who has a refresh token.
5. Have everyone else approve again with the same scope.
6. Archive the earlier workspace, but only if you no longer need it.

Archiving comes last because it revokes the OAuth tokens that run in that workspace, and it can't be undone.

**If setup trips on scopes.** While preparing the test users, you might see a pushed authorization request refused with `invalid_scope`. Either the request names a scope that the app doesn't have, or you edited the scopes a few minutes ago and `auth.claude.com` hasn't received the change. In the second case, wait and resend.